**Keeping connector sign-in working after December 4**

A sign-in page hosted somewhere other than its connector's address, and dependent on admin-set headers, needs one of two fixes: relocate it to the connector's address, or exempt it at the organization's gateway. Anthropic's changelog of December 12, 2026 gives the reason: from December 4 onward, such headers are sent to each connector's own address and nowhere else. This concerns managed connectors, which let Claude work in other apps, in Claude Desktop on third-party (3P), where Claude runs through the organization's chosen provider.